To call a Claude API resource from a shell, you name what you want to act on, then the operation, then any options. Listing models and listing a session's events look like this in the Anthropic CLI:

```sh
ant models list
ant beta:sessions:events list --session-id session_01...
```

A colon attaches a nested resource to its parent, while a space separates the resource from the action. Both lines are instances of the general `ant` command pattern, `ant <resource>[:<subresource>] <action> [flags]`, in which the subresource part is optional.